**What `anthropic-efs-review-removal` unlocks**

Assuming the review role with the source identity (`aws:SourceIdentity`) `anthropic-efs-review-removal` is the review policy's only path to deletion in the Amazon S3 Terraform setup file for Enterprise Frontier Safeguards (EFS). Such a session receives `s3:ListBucketVersions` and `s3:DeleteObjectVersion` for three prefixes: `review-cases/*`, `review-summaries/*` and `review-notices/*`. The prefix `review-responses/*` is left out, and the action `s3:DeleteObject` does not appear anywhere in the review policy.